Fabricated detail is the failure that a shortened account plan is meant to avoid. If Common Room has only sparse data on a company, Claude should not build a full plan from minimal input. It keeps the sections backed by real data and drops any of four others that lack support: Stakeholder Map, Engagement Analysis, Opportunities and Risks. The view that a brief, honest plan with noted gaps is far more useful comes from `generate-account-plan`, a Common Room plugin command in anthropics/knowledge-work-plugins.